AfterShip Channels for TikTok Shop, a plugin for Claude, lists 24 tools in the Claude marketplace. They span account checks, stores, products, listings, orders, shop performance, affiliate setup, creators, samples and outreach. The list opens with `check-billing-plan` and ends with `get-affiliate-listings`, with tools such as `get-orders` and `search-creators` in between.